**Claude Tag and routines**

Claude Tag is Claude working inside Slack, where people reach it by mentioning `@Claude`. Its use cases include catching up on a thread, triaging requests, tracking projects, answering data questions and fixing bugs. None of them has to be requested by hand every time, because each can be set up to run on a schedule or to watch a channel. Routines are the feature that converts any Claude Tag use case into a scheduled job.